A postdoc in a neurodegeneration lab spends her Fridays clicking through the Synapse website with a dozen tabs open, trying to learn which datasets exist and how each project is laid out. She would rather ask questions in plain language and get answers in one conversation.

The Synapse.org integration for Claude fits this job. Sage Bionetworks built it so that researchers can discover biomedical data across all of Synapse and see how projects are structured. Authorized users can also retrieve information on their data assets. Once the connector is set up in Claude, she can type a request such as "Search Synapse for single-cell transcriptomics datasets." What she can reach still follows the access controls defined for each Synapse project.